With `code_execution_20260521`, a request uses the newest version of Claude's code execution tool. An application on either of the other current versions, `code_execution_20250825` or `code_execution_20260120`, gets there by updating the `type` string:

```diff
- "type": "code_execution_20260120"
+ "type": "code_execution_20260521"
```

All three versions return the same documented response blocks. Claude Haiku 4.5 accepts the newest type, but there it behaves like `code_execution_20250825`.